# Screencast script: creating a Claude Developer API key

**Scene 1: the browser at platform.claude.com.**
"This is the Claude Console. I'm signing in now, and anyone without an account can create one here. By the end of this video I'll have a Developer API key, the secret my code uses to call the Claude API."

**Scene 2: the address bar.**
"Next stop is the API keys page, at `platform.claude.com/keys/api-keys`. I click **Create key**."

**Scene 3: the dialog opens.**
"My dialog starts by suggesting other ways to connect. Yours may skip this screen. If you do see it, click **Somewhere else** to reach the name field and the key's settings."

**Scene 4: the settings.**
"I type a name and then set three things: **Expires**, **Linked account** and **Scope**. **Linked account** says who the key acts as. My own name, tagged **(you)**, gives a personal key. A service account gives a service account key, but only organization admins can select one. **Not linked** gives a legacy workspace key, which new integrations shouldn't use. I'm choosing my name."

**Scene 5: the key appears, blurred.**
"Pause the video here when you follow along. The Console displays the complete key this one time, so I copy it immediately into a secrets manager. If I ever lose it, my fix is to create another key."

**Scene 6: a bash terminal.**

```bash
export ANTHROPIC_API_KEY="sk-ant-..."
```

"The SDK and the CLI now pick the key up from this variable. The setting lasts for this shell session only. Making it apply to every new shell, or setting it on Windows, takes different steps."